**Do Anthropic's Java companion artifacts restart at 1.0.0 like the C# ones?**

I did our C# migration to Claude API version `2026-10-21`, where the add-on packages went to 1.0.0. Now I'm on the Java service, which uses `anthropic-java-google-cloud`.

**Answer:** Java's numbers line up with the core library. `com.anthropic:anthropic-java` moves to 3.0.0, and these artifacts have a 3.0.0 release that goes with it:

- `anthropic-java-bedrock`
- `anthropic-java-vertex`
- `anthropic-java-aws`
- `anthropic-java-foundry`
- `anthropic-java-google-cloud`
- `anthropic-java-mcp`

Set `anthropic-java-google-cloud` to 3.0.0 in the same change that raises `anthropic-java`, along with any other listed artifact in your build. Services that call Claude 4.6 or lower models on Amazon Bedrock stay on their current SDK version, because `2026-10-21` isn't available for those models there.